**Decision guide: where to look when working with Zoom AI Companion**

The Zoom plugin in Anthropic's knowledge-work-plugins GitHub repository (`partner-built/zoom-plugin`) points developers to different places for different questions about the Zoom AI Companion API. Its rest-api skill sets out the division in the reference file `ai-companion.md`.

**Which endpoints exist?** Read `ai-companion.md` itself. Endpoint discovery and inventory is the use that the file names for itself, and it calls itself the authoritative endpoint inventory for AI Companion. Its content mirrors the official Zoom API Hub OpenAPI document for this product area, and the listed methods and paths are generated from the API Hub `paths` object.

**What stands behind that list?** The canonical source, according to the file, is the OpenAPI JSON, a machine-readable API description, at https://developers.zoom.us/api-hub/ai-companion/methods/endpoints.json.

**Which scopes does a call need?** Go to the Zoom API Hub page for the specific operation. Scopes are the named permissions behind a call. The reference notes that Zoom defines their names operation by operation and that granular names are frequent, so it asks developers to check the exact scopes there before implementation begins.

**What pattern should the orchestration follow?** Open the rest-api skill's `../examples/` folder, which serves orchestration patterns. One warning applies to it: the reference says not to treat the examples as the canonical source of path names.